A freelance translator named Tomasz keeps a checklist of deadlines on his phone's home screen. He typed the items himself, and the panel also draws on an app he connected to Claude. Now he wants Claude to rework it to use a different service.

His panel is a widget that Claude made in the Claude app for Android, where widgets are in beta on the Pro, Max, and Ultra plans. He can request the change in the chat where he made the widget, or in the Tell Claude what to change box on the widget's page. The request has a cost: asking Claude to change which services or actions a widget uses erases the data entered into it. Disconnecting or turning off an app that the widget uses does the same. Entries live only on that device, so Tomasz should note his deadlines elsewhere first.